**Renaming a session**

*I've got four Claude Code sessions going in the Claude Desktop app and I can't tell them apart by name anymore. Is there a way to change what one is called?*

Yes. In the Code tab, each conversation is a session with its own title, and you can edit that title yourself. Open the session you want to rename, then click the session title in the title bar. Repeat that for each of the four. You can also ask Claude in plain language to rename another of your local, SSH, or WSL Code tab sessions.